**`MULTI_STATEMENT_COUNT` in the Snowflake SQL API v2**

`MULTI_STATEMENT_COUNT` is the session parameter that declares how many statements a request holds. Its default is `"1"`, and `"0"` allows any number. For a multi-statement request, the `200` or `202` response contains a parent `statementHandle` and a `statementHandles[]` array of child handles:

```json
{
  "statementHandle": "01b2...",
  "statementHandles": ["01b2-child1", "01b2-child2"]
}
```

Each child has to be polled and fetched on its own, because a `GET` on the parent gives per-child status without data. The snowflake-api skill reference in Anthropic's claude-tag-plugins repository describes this behavior.